A data engineer joining quality and maintenance tables at a stamping plant notices that both departments talk about "the work order," and wonders what to call the job number on a defect report. Anthropic's claude-for-manufacturing plugin settles this in its NCR contract, which defines the nonconformance report (NCR) that `ncr-writeup` emits and `root-cause-capa` consumes. The production work order field is named `production_wo`, with a companion `production_wo_verbatim`, and it is never named `work_order`. The reason given is that a maintenance work order is a different record. The field is a string or null and is marked "Degrades." The engineer maps the production job to `production_wo` and keeps the maintenance department's work orders out of that field.